One rival drug puzzles a commercial strategy manager. It is already sold for another disease, yet it is only in Phase II for the disease her own candidate treats. Should her table call it marketed?

Under the asset-comps skill from Anthropic's anthropics/life-sciences repository, it reads as Phase II. The skill's enumeration phase records each competitor's development stage in the indication of the subject asset (the drug being analyzed) and the region the stage applies to, together with its source. A higher stage in another indication or region is recorded separately, so a drug marketed elsewhere but in Phase II here shows as Phase II.

The rest of each competitor's record holds the drug name (generic, and brand if applicable), the company or sponsor, the target and mechanism class, and a category. The manager's rival keeps its marketed status as a separate item.